How do you know that an MCP tunnel install in Claude Enterprise holds the same certificate authority (CA) that setup added under **Certificates**? After the new certificate is being served, an Owner holds the value that you print from the install against that entry. Different values mean that no CA may be revoked, and the next move is replacing the CA that setup created. The value being compared is the CA fingerprint. On a research preview tunnel, this requires release 3.0.0 or newer.